**We post "approval needed" to a reviewer channel on each `session.status_idled` from Claude Managed Agents. Sometimes reviewers find nothing to approve. What's going on?**

That webhook covers more than approvals. It also fires when the agent is waiting for a custom tool result or for the next message, and when the session has paused at its budget, the spending cap set on the session. The payload holds only the event type and resource IDs, so it doesn't say which case you have.

To spot a budget pause, list the session's events, find the latest `session.status_idle` event and read its `stop_reason`. A value of `budget_reached` means the cap stopped the session. Retrieving the session won't answer it, since the session object has no `stop_reason` field. Mind the spelling too: the webhook is `status_idled`, and the session event is `status_idle`.